Kofi leads a QA team and keeps receiving pull requests whose description is a single line, leaving his testers to guess what changed and what to check. He is looking for a way for developers to hand over something fuller.

The Commit Commands plugin in the Claude marketplace on claude.com lists comprehensive pull request descriptions among its key features. According to the listing, these descriptions include summaries and test plan checklists: a summary of the change and a list of items to verify. Developers create pull requests in the plugin with this command:

```
/commit-push-pr
```

It commits, pushes to a feature branch and opens the pull request in one step, and it needs the GitHub CLI (`gh`) to be authenticated for that final part.